**Where can I get Claude Opus 5.5 if my team already buys through a cloud provider?**

*We have accounts with AWS, Google and Microsoft, and procurement prefers one of those.*

All three are covered. Claude Opus 5.5 is offered on seven platforms:

1. The Claude API
2. Amazon Bedrock
3. Amazon Bedrock (bedrock-runtime)
4. Claude Platform on AWS
5. Claude Models on Google Cloud (Google managed)
6. Claude Models on Google Cloud (Anthropic managed)
7. Microsoft Foundry

That makes three options on the AWS side, two on Google Cloud, one from Microsoft, and Anthropic's own API. Before signing anything long-term, note that Claude Opus 5.5 is a legacy model, with Claude Opus 5.6 as the current Opus release.